Claude Code, as Anthropic reported on May 14, 2026 in "How Claude Code works in large codebases," was running in production in four kinds of demanding settings: monorepos of multiple millions of lines, decades-old legacy systems, distributed architectures spanning dozens of repositories, and organizations with thousands of developers. Anthropic noted that such environments raise problems smaller and simpler codebases don't have. Its two examples were build commands that change from one subdirectory to the next and legacy code scattered across folders that share no root.